Stage crews use a lighting rental app to ask, "Will these eight fixtures fit on one circuit?" Claude has the code execution tool, the Claude API's sandbox for running commands, but on this kind of question it sometimes just answers. The developer wants the total calculated by a program.

Adding eight wattages sits on the border between simple arithmetic, which Claude answers directly, and multi-step math, for which it runs code. Wording settles it. Supported models such as `claude-opus-5-6` run code for explicit requests to "run," "compute," or "execute," so a borderline request should ask outright.

```python
import anthropic

client = anthropic.Anthropic()

response = client.messages.create(
    model="claude-opus-5-6",
    max_tokens=4096,
    messages=[{
        "role": "user",
        "content": "Do 575, 575, 750, 300, 300, 150, 150 and 90 watts stay under 2400? Run code to verify this.",
    }],
    tools=[{"type": "code_execution_20250825", "name": "code_execution"}],
)
```